# Questions about reading and reorganizing decks with the `pptx` skill

**A user only wants text from a deck pasted into an email. Does Anthropic's `pptx` skill still apply?**
Yes. The skill, defined in `skills/pptx/SKILL.md` of anthropics/skills, covers extracting text from any `.pptx` or `.potx` even when the content will be used elsewhere. Its description says to trigger on "deck," "slides," "presentation" or such a filename regardless of the user's later plans. Creating, editing, combining and splitting files, and work on templates, layouts, notes or comments, all count too.

**How does Claude get the text out?**
With `python scripts/slide_text.py deck.pptx`. The markdown output has one block per slide, headed `<!-- Slide number: N -->`, holding the title, text, tables, chart data, picture alt text and speaker notes. It also reads `.potx` templates.

**Is all chart data included?**
Not for scatter and bubble charts, where only the series names appear.

**Where should speaker notes be written in a generated deck?**
In `slide.addNotes("...")`, as plain text, once per slide. The skill says never to put them in a text box on the slide.

**How is a slide copied?**
`scripts/add_slide.py unpacked/ slide2.xml [--after slideN.xml]` duplicates a slide or a `slideLayoutN.xml` and handles the package bookkeeping. With `-o out.pptx` it accepts a `.pptx` directly.

**How are leftover files removed?**
`scripts/clean.py unpacked/` deletes slides, media and rels that are no longer referenced. It should run only after `<p:sldIdLst>` is final.